**Half an answer arrives, then the stream ends**

A user asks about shipping times, Claude's streamed reply breaks off mid-sentence, and nothing further happens. With the SDK helper for message threads (a beta feature in which the Claude API stores the conversation briefly so requests stay small), that silence is expected: recovery from a dropped stream is the application's job. The shipping question does not have to be supplied again. Invoking the thread helper's send method with an empty call, passing no messages, sends the interrupted turn once more.